A solar installer's quoting agent drafts documents in its container and also updates records in an outside customer database. Wanting one uniform setup, the developer starts pasting the same approval rule onto both sets of tools.

Claude Managed Agents recommends treating them differently. For the built-in `agent_toolset_20260401` (bash, file operations, web tools), the advised permission policy is `auto`, where the server evaluates each call and runs it, denies it or pauses for approval. The database is reached through an `mcp_toolset`, which grants access to a connected MCP server's tools and defaults to `always_ask`. It accepts `auto` too, but then calls to a third-party service can run with no one reviewing them. The default is best left alone unless the installer actually asks for fewer approvals.

So the developer sets `"permission_policy": {"type": "auto"}` on the agent toolset and writes no policy on the MCP toolset.